**Why a periodic full listing is still needed**

A remote session can change status or be deleted without its activity timestamp advancing, and in rare cases new activity gets a late timestamp or none. A Claude Enterprise integration that relies only on activity polling in the Claude Compliance API sees no entry and no error for these events. From time to time, therefore, call `GET /v1/compliance/apps/sessions/remote` in the default order and list every session. Fetching a transcript works regardless of that timestamp; the limitation belongs to the `order_by=updated_at` poll.